**MCP tunnels need existing servers**

MCP tunnels, a research preview feature of Claude Platform, direct traffic to MCP servers that live inside your private network. Hosting is outside what a tunnel does: it has no place to run server code. For that reason, one or more MCP servers running in your private network is a listed prerequisite for creating a tunnel in the Claude Console.